**The laptop and the system: questions about Bradley Axen's view at Block**

The employee laptop came up twice when Bradley Axen, Block's Head of AI Capabilities, spoke with Anthropic for an interview published October 8, 2026: once as a security concern and once as a place where useful knowledge lives.

*Why does Axen see laptops as a security concern?*
He said it is surprising how much an employee can do on one if they aren't paying attention, including things people are assumed to avoid because they know better.

*What does he expect to change?*
He thinks remote workstations make up a lot of the future of work, since they are easier to secure. They also help with other LLM problems, and he named filling up disk space as one.

*How does Block limit the worst outcomes?*
Axen said a big part of the answer is systems that are secure by default. Using a network allow list instead of a deny list was his example of a measure that stops the worst kinds of problems.

*What useful knowledge sits on his own laptop?*
He keeps a set of local skills there. They let him work in the web front end of Square, Block's product for sellers, although front-end development is not his trade.

*Where does he think such knowledge should end up?*
Block has thousands of people working with AI, each learning what works and improving the systems around them. Axen's advice to other engineering teams is that organizational maturity arrives when that context and organizational knowledge is remembered at a system level rather than an individual one.